**The review instructions of the Anthropic SDK for Go**

The GitHub repository anthropics/anthropic-sdk-go, home of the Anthropic SDK for Go, keeps its code review instructions in a file named `REVIEW.md`. The file sorts findings into two groups: issues to report as "Important", alongside functional bugs, and issues not to report.

A generator writes most of the file. The one exception is the part headed "This repository's own rules", where rules for reviewing the repository's hand-written code go. A change anywhere else in the file belongs in the generator.

Several of the generated rules concern the scope of a pull request (PR). A reviewer reports a violation of the repository's `CLAUDE.md` as Important and quotes the rule that was broken. A new public name, parameter or option is Important when the PR description does not list it. So is a behavior change that still applies with the PR's feature switched off.

A second group deals with duplication and tests. When logic exists more than once, a fix made to just one copy is reported. A behavior change is reported if it has no test that fails before the change and passes after it. Hand-written lists get a related rule: a list of fields, variants or names that generated code also carries is Important when a missed member would cause a bug and there is no tripwire test.

Comments are reviewed at the same level. `REVIEW.md` marks as Important a comment that restates the code, and a comment that runs past three lines on a symbol that is not public.